In a text-adventure game, Claude narrates and the story lengthens with each player move, so every turn reprocesses the world rules and all earlier scenes. Prompt caching with explicit breakpoints on the Claude Messages API handles both parts. One `cache_control` marker goes on the system prompt block, and another goes on the final block of the final user message, whose `content` is written as a list of text blocks. In the Python SDK:

```python
import anthropic

client = anthropic.Anthropic()

response = client.messages.create(
    model="claude-opus-5-6",
    max_tokens=1024,
    system=[
        {
            "type": "text",
            "text": "...long world rules",
            "cache_control": {"type": "ephemeral"},
        }
    ],
    messages=[
        {"role": "user", "content": [{"type": "text", "text": "I enter the cave."}]},
        {"role": "assistant", "content": "A torch flickers ahead."},
        {
            "role": "user",
            "content": [
                {
                    "type": "text",
                    "text": "I grab the torch.",
                    "cache_control": {"type": "ephemeral"},
                }
            ],
        },
    ],
)
```

Each turn, the second marker moves to the newest message. Earlier blocks lose their marker, yet a request within 5 minutes still reads them from the cache and refreshes their lifetime.